`cost-optimize` and `hillclimb` are commands of the Claude API skill, run in Claude Code in that order. The first profiles where tokens go and applies the cost levers in sequence, beginning with caching:

```text
/claude-api cost-optimize
```

The second searches for a cheaper configuration and is launched from the directory that holds the evaluation:

```text
/claude-api hillclimb
```